**Q: In Claude Desktop on 3P, my local Code sessions show my project's usage tag in the telemetry, but the ones I run over SSH don't. Why?**

Whether a Code session gets tags from a project depends on where it runs. On your own computer, in a folder that belongs to one project with tags, the session's telemetry also carries that project's tag attributes, such as `claude.project.client`. An archived project gives none. Over SSH or in WSL, the session gets only its own tags. To label those sessions, set the tag on the session itself from the **+** menu under **Tags** before it starts, which requires Claude Desktop 19.28495.1 or later and a tag that your administrator allows on sessions. Usage tags are in beta.